**Yesterday Claude was following something I raised at the top level of our Slack channel. Today it seems to have dropped it. Was its memory wiped?**

Channel memory and history are intact. What probably changed is the channel's own Claude Tag session, which handles top-level messages outside any thread. Claude replaces it with a fresh one after about an hour with no activity in the channel or its threads, or when the channel's configuration has changed since the session started. It also replaces a session that is about a day old, waiting until the channel and the threads it's working in have gone quiet. These times are approximate and can change.

The only visible effect is that Claude no longer carries what the previous session was working on.